**Q: My Claude Opus 5 agent keeps announcing every move. How do I quiet it down?**

Claude Opus 5 narrates readily in agentic work. It tends to announce what it is about to do, and its per-message output in agentic sessions is often longer than prior models'. Describe the cadence and shape of updates you want:

```text
Before your first tool call, say in one sentence what you're about to do. While working, give a brief update only when you find something important or change direction. When you finish, lead with the outcome: your first sentence should answer "what happened" or "what did you find," with supporting detail after it for readers who want it.
```

This covers the start, middle, and end of a task.